**How `claude_code.py` finds its prompts**

`claude_code.py`, a script in the long-horizon coding agent demo (the archived repository anthropics/riv2025-long-horizon-coding-agent-demo), locates the `prompts/<project_name>/` directory from a base path read like this:

```python
current_dir = os.environ.get('PROJECT_ROOT', os.getcwd())
```

The `PROJECT_ROOT` environment variable is used if it is set; otherwise the current working directory is used. When the script is spawned as a subprocess, that working directory is the cloned target repo, for example `/app/workspace/agent-runtime`.